Lucía is writing error handling for a retailer's internal tool. She gets a 403 while looking up a Slack attachment and searches the status line for a reason, but the number alone doesn't say which problem occurred.

Her tool uses Get Bundle Target, a beta Claude Tag endpoint of the Claude API. It retrieves one Bundle Target, which is one Bundle attached to one Slack channel or workspace, through `GET /v1/organizations/claude_tag/bundles/{bundle_id}/targets/{target_id}`. The endpoint reports its specific error code in the response body, as the value of `error.details.error_code`.

Lucía should parse the body, go into `error`, then `details`, and read `error_code`. There she may find `api_key_scope_missing`, `claude_tag_writes_not_enabled`, `compliance_configuration_restricted` or `organization_level_scoped_api_key_required`, all of which come with status 403. General HTTP errors can also occur.